`/status` is the Claude Code CLI command to use for checking whether managed settings, the policy an organization deploys, apply to WSL sessions on Windows. Run it in the CLI inside the WSL distribution and read the `Setting sources` line in its output. This check follows the deployment of `wslInheritsWindowsSettings: true`, the key that extends Windows policy to Claude Code sessions running in WSL.

```text
/status
```